**Trying to pick a network setting for a Claude Managed Agents environment. What are my choices, and how do they differ?**

An environment has two networking modes. With `limited`, the agent's web tools (`web_search` and `web_fetch`) reach only the hosts named in `allowed_hosts`, and a listed host is open to the sandbox as well. That mode fits any job whose sites you can write down beforehand.

The other mode, `unrestricted`, exists for jobs whose sites can't be listed in advance. Its reach goes beyond the two web tools: the whole sandbox gets full egress. If you use it, keep secrets and sensitive files out of that sandbox. If you are configuring the environment for someone else, offer them `unrestricted` with that warning and let them make the decision.